**Q: So here's my situation: I joined our Claude Enterprise org months ago, but I also kept a personal Pro account on the same work email. Now the domain's been claimed. Does already being in Enterprise mean I'm stuck with starting fresh?**

It doesn't. Someone who holds both a personal Claude account and an existing Claude Enterprise account can still choose "Bring what you can," the option that moves personal account data into the organization's workspace. The banner titled "Choose what happens to your personal data" appears in your personal account and also in your organization, since you've already joined. Click "See options" to choose. The exception is an organization with HIPAA readiness or customer-managed encryption keys (CMEK) turned on, where only "Start fresh" is available.